**Q: If I disable web fetching in Claude Code, Claude can't reach the internet at all, right?**

Not quite. Outside the sandbox, if Bash is allowed, Claude can still reach any URL with `curl`, `wget` or other tools. Rules for WebFetch, the tool that looks things up on web pages, don't close that route.

Here is what you can control:

- **Block a domain:** add a `WebFetch(domain:...)` rule for it to `deny`.
- **Require a prompt for a domain:** add the rule to `ask`.
- **Turn WebFetch off:** add `WebFetch` to `deny`, or set `CLAUDE_CODE_DISABLE_WEB_FETCH` to `1`.

This settings example blocks one domain:

```json
{
  "permissions": {
    "deny": ["WebFetch(domain:example.com)"]
  }
}
```